Code intelligence, refactoring, and analysis for the Go programming language are available in Claude Code through a Go language server. Anthropic supplies that language server integration as a plugin in its claude-plugins-official GitHub repository, the home of Anthropic's own plugins. A developer looking for Go support of this kind will find it under the name gopls-lsp.